**Q: What preprocessing goes before veloVI training, and with what settings?**

Two scVelo calls make up the preprocessing step in the veloVI reference of the scvi-tools skill, which belongs to the bio-research plugin in Anthropic's knowledge-work-plugins repository. The first filters and normalizes the data with `min_shared_counts=20` and `n_top_genes=2000`. The second computes moments with `n_pcs=30` and `n_neighbors=30`, and the reference labels that call as being for the comparison with scVelo.

```python
import scvelo as scv

scv.pp.filter_and_normalize(
    adata,
    min_shared_counts=20,
    n_top_genes=2000
)

scv.pp.moments(adata, n_pcs=30, n_neighbors=30)
```

Here `adata` is the AnnData object that holds the spliced and unspliced count layers. Filtering and normalization come first, and moments follow.